**Q: The Commercial Counsel plugin setup says Box isn't connected. I assume I can carry on without it and just paste documents in?**

Yes. The cold-start-interview skill of the plugin (`commercial-legal` in anthropics/claude-for-legal) says the plugin works without Box: you paste documents instead of pulling them. Connecting Box makes document pulls automatic. The skill tells Claude to explain how to connect any connector that shows as not connected, and Box is its worked example. In Claude Cowork, the path is Settings → Connectors → Add → Box → sign in. In Claude Code, you add the Box MCP (Model Context Protocol connector) to your config or add it via `/mcp`.